A midstream block is one that stops a Claude Opus 5.6, Opus 5.5, or Opus 5 request after Claude has started responding. Two sets of tokens are charged in that case: the input tokens and the tokens streamed before the block. Both are billed at the rates of the model that produced them.